**Q: An earlier `Read` of a file was removed from context, and I still need `Edit` to work on that file. Do I have to get the file read again, or does the Claude Agent SDK for TypeScript offer another route?**

There is another route. Version 0.2.83 of the Claude Agent SDK for TypeScript added the `seed_read_state` control subtype for this situation. It seeds `readFileState`, the record of which files were read, with an entry of this shape:

```ts
{path, mtime}
```

Here `path` identifies the file and `mtime` is its modification time. With the state seeded, the `Edit` tool works even after the originating `Read` was removed from context. You need 0.2.83 or later to use this control subtype.